**Q: New admin here. Once Claude Tag is launched in Slack, where do I manage it?**

Go to claude.ai's Organization settings › Products › Claude Tag, the same page where setup ran. After launch it holds:

- The enable switch for the organization.
- The `Who can tag Claude` row, whose `Edit` lets you choose who may use Claude Tag.
- The `Direct messages` row, whose `Edit` opens the `Allow direct messages` toggle.
- The included-usage meter, if you started on a promotion.
- `Claude’s access`, below the rest, whose `Channels` tab has a page for Slack and a page for each workspace and channel.

Claude Tag requires a Team or Enterprise plan.